A program manager is overseeing a code migration in which many AI agents and several engineers work at once. Each agent runs in someone's private window, and she cannot tell how far along the whole effort is.

Block runs this kind of work on Buzz, its open-source collaboration workspace for human-agent teams. In Buzz, humans and AI agents work side by side in shared channels and threads. Bradley Axen, Head of AI Capabilities at Block, whose team builds Buzz, described the arrangement in an Anthropic interview dated October 8, 2026. In Block's migrations, a human engineer steers, Claude Fable 5 orchestrates the work across many sessions, and smaller models like Opus or Sonnet do the individual tasks. Block runs that whole setup on Buzz. Axen's stated benefit was oversight of progress: "It gives us great visibility into how the team is progressing."